About a second is the time that WeInc gives for making a website once a user has explained their business to Claude. The work is split in a simple way: the person says what they do, Claude turns that description into the site's wording, and the plugin builds the site. This figure comes from the Claude marketplace listing for Instant Website by WeInc and is WeInc's own claim.